The Mapbox connector's listing in the Claude marketplace suggests a workflow in two stages. First, the user explores an idea on an interactive map in Claude. Then the user takes that idea to Claude Code and turns it into something that they can "run, share and launch," in the words of the listing.